`allowWrite` in Anthropic Sandbox Runtime (srt) lists the only paths a sandboxed process may write to. Writes follow an allow-only model: they are denied everywhere by default, and an empty `allowWrite: []` grants no write access at all. The companion setting `denyWrite` creates exceptions inside allowed paths, and the deny takes precedence. This entry permits writes to the current directory and /tmp:

```
allowWrite: [".", "/tmp"]
```